Teams planning to set tags on claude.ai projects from code should account for the feature's release stage: it is in beta. Alongside an Admin API key and the IDs of the projects to tag, there is a beta header value to know. For project tags, that value is `ce-project-tags-2026-10-09`, and it should be copied exactly as written.